Replacing a tunnel's CA certificate without a gap is possible because a tunnel has room for two unarchived certificates at once, and two is also the maximum. A new certificate can therefore sit alongside the one it is meant to replace. This cap applies only to certificates that have not been archived, and it is stated in the reference page for the `anthropic_beta_tunnel_certificate` data source of the Anthropic Terraform provider (`anthropics/anthropic`).